The Melon plugin for Claude, a music plugin in the Claude marketplace, has six tools whose names begin with `detail_`. They are `detail_get_playlist_songs`, `detail_get_content`, `detail_get_artist_songs`, `detail_get_artist_albums`, `detail_get_musicstory` and `detail_get_content_detail_url`. The plugin's listing names browsing detailed information about artists, albums and tracks as one of the things that Melon lets a user do.